**Q: What does the knowledge-wiki quickstart in anthropics/claude-quickstarts need in order to run? Do I have to sign up for something first?**

The quickstart, which lives in `managed-agents/knowledge-wiki`, runs entirely on Claude Managed Agents, which is in beta. It uses four pieces of that platform: memory stores, agents, sessions and dynamic workflows. The wiki itself is plain markdown kept in a memory store, and the build is one session running one dynamic workflow.

According to the quickstart's setup file, skill.md, Managed Agents is enabled by default for API organizations, and the SDK sends the beta headers itself, so you don't add them by hand. On your own machine you need Python 3.11 or later.